# Fixing `ProxyJump`, Kerberos, and host key messages in Claude Desktop on Windows

**Symptom.** An SSH session in Claude Desktop on Windows won't connect, and Desktop shows one of these messages, where `<host>` is the remote machine's name:

* `ProxyJump isn’t supported`, or `<host> needs a jump host, which Claude can’t use here`
* `Kerberos isn’t supported`, or `<host> needs Kerberos, which Claude can’t use here`
* `Host key can’t be checked`, or `Claude can’t check <host>’s key here`

**Cause.** All of these messages point to the same situation: Desktop is using its own built-in SSH client rather than Microsoft's OpenSSH client. The fix is to move the connection over to Microsoft's client.

**Fix.**

1. Check how Desktop was installed. A copy from the Microsoft Store has to be replaced with one installed through the download buttons on the Desktop page, so that Desktop can use Microsoft's OpenSSH client.
2. Open PowerShell and print the client's version:

   ```powershell
   ssh -V
   ```

   The output must contain `OpenSSH_for_Windows_` and a version of 9.4 or later.
3. When the output shows anything else, choose one of two routes. Either add the **OpenSSH Client** optional feature in Windows and install the pending Windows updates, or install Microsoft's newer OpenSSH build.
4. Quit Desktop and open it again.

**If the message returns.** When the same message appears after these steps and another person manages the Windows computer, send that person Desktop's logs.